**Does routing through Europe mean storage in Europe?**

Traffic being routed to a European country does not mean the data is kept there. For commercial products like the Anthropic API and Claude Enterprise, Anthropic may by default send traffic to select countries across the US, Europe, Asia and Australia, unless the customer instructs otherwise or a different arrangement is agreed. Where traffic goes and where data is stored are two different questions, and the answer to the second is the US.